**Directions, supporting files and code in one bundle**

Teaching Claude a workflow can take written directions, files to consult or use in the output, and executable code. Those three kinds of content, called instructions, reference materials, and scripts, travel together in one folder. Inside an example folder named `my-skill-name`, the `SKILL.md` instruction file sits next to the `scripts`, `references` and `assets` folders. The complete bundle is a Claude skill.